A knowledge manager is tidying the company's Claude skills and wants two lists: the ten most invoked and the ten least invoked. The Claude API's beta Get Skill Usage endpoint (Claude Enterprise plan, `read:analytics` scope) sets sort direction with `order`, either `asc` or `desc`. It applies to `order_by`, or to the default sort field, `skill_name`, when `order_by` is omitted.

```
GET /v1/organizations/analytics/skills?date=2026-04-02&order_by=invocation_count&limit=10
GET /v1/organizations/analytics/skills?date=2026-04-02&order_by=invocation_count&order=asc&limit=10
```

The first request needs no `order`, because the direction defaults to `desc` when `order_by` names a metric, which gives a top-N ranking. For the endpoint's own sort column the default is `asc`. Sorting returns 400 if the request also has `group_by[]` or a filter on `product`, `rbac_group_id` or `user_id`.